**Q: 401s, 404s, 429s from the Zoom REST API. What does each usually point to?**

The fast decision tree in the partner-built Zoom plugin's REST API preflight runbook (Anthropic's knowledge-work-plugins repository) maps each symptom to likely causes:

- **401 or invalid token:** a wrong OAuth flow, an expired token or a scope mismatch.
- **404-like behavior:** a wrong endpoint path or version, or a wrong resource ID.
- **429 spikes:** a missing backoff or queue strategy.

For the 404 case, the runbook also warns about confusing the numeric Meeting ID with the Meeting UUID. For 429 responses, its minimal retry policy is exponential backoff with jitter, with high-volume endpoints placed behind queue or batch workers.